**Am I right that the BoardWise plugin handles more than complaints? My letter from the board is about an audit.**

Yes. Complaints are one of five example situations given in the Claude marketplace listing for BoardWise, a read-only educational MCP server for licensed professionals facing state licensing-board matters. The other four are CEU audits, consent agreements, hearing notices, and self-reports. Claude can use BoardWise to surface curated resources for situations like these, so a CEU audit falls within what the listing names. Keep in mind that the listing presents everything BoardWise returns as general educational information rather than legal advice.